To read pages of the Model Context Protocol (MCP) specification in markdown, fetch them with a `.md` suffix, as in `https://modelcontextprotocol.io/specification/draft.md`. Finding the relevant pages begins at the sitemap, `https://modelcontextprotocol.io/sitemap.xml`. Three topics are singled out for review: tool, resource and prompt definitions; transport mechanisms, namely streamable HTTP and stdio; and the specification's overview and architecture. These are the instructions that Claude receives for studying the protocol documentation in the mcp-builder skill, part of Anthropic's anthropics/skills repository.